A `compact_20260112` entry in a tool runner's `context_management` parameter enables compaction at a token threshold, and it also rules out the other kind. While the entry is present, the Claude SDK tool runner (beta) can't compact on demand through `compact_before_next_turn()` or its equivalents in other languages. Use a single kind of compaction on each runner.